`/demand-draft`, a skill in the litigation-legal plugin of Anthropic's claude-for-legal repository, includes five built-in soft templates: payment demand, breach/cure notice, cease and desist, employment separation demand and preservation demand. Each one is a skeleton of headings and expected content. The skill uses them only when no seed doc, meaning a template document listed in the plugin's `CLAUDE.md` for that demand type, has been provided. It also tells Claude to deviate from a skeleton when the facts require it.